Suppose a tool has nested properties in its schema, or it runs inside an agentic workflow, or the function behind it must be called with the right types. A plain need to validate tool parameters belongs on the same list. On the Claude API, all four needs point to strict tool use, which is enabled by adding `strict: true` to the tool's definition and holds Claude's inputs to the JSON Schema.